**Decision guide: irregular cases in tres-recon-gaps**

This guide covers what the tres-recon-gaps skill, from the TRES Finance plugin for Claude Code, prescribes when gap data or requests depart from the usual path. A gap is the calculated ledger balance minus the historical balance.

**If the `gap` field times out on a large dataset,** read `assetBalance.reconciliation` instead. It holds the same value and is more reliable. The `reconciliation` query, scoped by `endDate`, supplies `gap` and basic balance fields, but `assetBalance` is preferred for enriched data because it returns `historicalBalance` and `fiatValue { value, unitPrice }`.

**If you filter `assetBalance` by id,** type the list for `id_In` as `[String]`; `[ID]` is the wrong type.

**If an asset has `unitPrice = 0`,** show "—" as its fiat gap and keep the token gap on display.

**If `historicalBalance` is negative,** display it unchanged, adding a visual flag when the value is extreme.

**If the asset filter leaves zero rows,** say "No gaps found for [assets] on [date]".

**If the user wants gaps per wallet,** group by `belongsTo.identifier` in place of the default `asset.symbol`. Sorting stays the same: groups descend by absolute net fiat gap, which each header shows, and rows descend by absolute fiat gap.

**If a token gap is very large but nearly worthless in fiat,** keep it. Fiat ordering places it near the bottom.

**If the user says they are finished adding plugs,** call `triggerDataCollect`, which returns `success` and `message`, or an equivalent mutation, introspecting with `get_schema_summary` if needed. TRES then syncs the latest on-chain balances so that the gaps update.